A museum's digital team packs exhibit images and thousands of caption files into one plugin. Their script handles `400` responses, but this upload returns `413` and falls through unhandled.

Plugin and version uploads in the Plugins API for Claude Enterprise organizations have three size limits. The request body may be at most 200 MB, and a larger one returns `413` with the error type `request_too_large` instead of `400`. The files may total no more than 200 MB uncompressed, so a zip that fits in the request can still be too big once unpacked. An upload may also hold at most 5,000 files, a number Anthropic can raise. Breaking either of those last two limits returns `400`.

The script should handle `413` separately and, before sending, measure the body size, sum the uncompressed sizes and count the files.